# The classification that vanished

A hardware startup blocks uploads of design documents marked with a certain Purview classification. During testing, a teammate edits a copy, strips the marking, and uploads it to Claude with no objection from the gate.

This follows from how labels work in Inference hooks, the Claude Enterprise feature that sends requests to an organization's AI security server for an allow or deny verdict. File checks (beta) produce file frames whose `sensitivity_labels` object reports Microsoft Purview sensitivity labels (MIP labels). The object repeats what the file says. A label is only text in the file, so anyone able to edit the file can change it or remove it.

A `found` result with an empty `labels` list therefore means that Anthropic found no label, which doesn't show that the file never had one. The startup's policy needs an explicit verdict for that case, and a permissive `label_id` isn't proof of the contents.